**Decision guide: platform, API and version for Claude's web fetch tool**

Three questions, taken in order, settle how you can give Claude web fetch, the tool that retrieves the full content of webpages and PDF documents.

**1. Which platform serves your requests?**

The Claude API, Claude Platform on AWS and Claude Models on Google Cloud (Anthropic managed) form one group with matching availability. Microsoft Foundry is separate, and it divides into deployments hosted on Azure and deployments hosted on Anthropic.

**2. Which API will you call?**

- In the first group, either API works, and all models are covered in both. With the Messages API you add a `web_fetch` tool to the request's `tools`. With Managed Agents, web fetch belongs to the agent toolset and is on by default once that toolset is added.
- On Microsoft Foundry, plan for the Messages API. It is the only API listed for web fetch there, under both kinds of hosting, and it covers all models.

If you need `max_uses`, `citations` or `cache_control` on web fetch, choose the Messages API, because Managed Agents does not offer those settings.

**3. On Foundry, who hosts the deployment?**

- Hosted on Azure: use `web_fetch_20250910`, the basic version and the only one supported. Dynamic filtering, response inclusion and cache bypass are all absent.
- Hosted on Anthropic: any version is open to you, up to the latest, `web_fetch_20260318`.

Dynamic filtering is the feature in which Claude writes and runs code that trims fetched content before it reaches the context window, which lowers token use. It is available with Claude 4.6 and later models and Claude Mythos Preview, so a platform that supports the newer versions is one requirement and a suitable model is another.